**Q: Clicked "Continue with email" on Claude with my university address and nothing has shown up. What now?**

Work through four checks when a Claude login email doesn't arrive:

- Look in your spam and junk folders for emails from @mail.anthropic.com.
- Check your server's quarantined emails.
- Whitelist @mail.anthropic.com in your email settings, meaning add it as an allowed sender.
- Try logging in again after a few minutes.

The message you want has the subject line "Secure link to log in to Claude.ai." Your type of address may matter here. People with business, government, or .edu email addresses may need to contact their IT department to adjust email security settings, so ask your university's IT staff if these checks turn up nothing.